To check whether a particular person is nearing their 5-hour or 7-day limit in Claude for Government, an organization owner opens the Users page and reads the Usage bars there, rather than looking on the Analytics page. An owner who wants usage records delivered to a collector that the organization runs should also look beyond Analytics, because that topic belongs to Compliance and telemetry.